Adaptive thinking is the replacement for the `budget_tokens` thinking budget on Claude API models that reject the budget:

```json
{"thinking": {"type": "adaptive"}}
```

A 400 greets `budget_tokens` on Claude Opus 5.6, Claude Sonnet 5.6, Claude Opus 5.5, Claude Opus 5, Fable 5, Fable 5.1, Fable 5.2, Opus 4.8, Opus 4.7 and Claude Haiku 5.5. On Claude Haiku 5.5, the adaptive setting is paired with `output_config.effort`. Older models that still take the field have a rule of their own: `budget_tokens` must be smaller than `max_tokens`, and an equal or larger value gives a 400.